**Q: MCP tunnel compromise in Claude Enterprise. Tunnel archived, stack stopped. Who do I tell, and what do I investigate?**

Reporting and investigating the incident takes three steps:

1. **Notify Anthropic.** Contact your Anthropic account team. If any attempt to revoke one of the tunnel's tokens failed, report that too.
2. **Rotate OAuth tokens and secrets.** Do this for each server that the tunnel routes to, including any authorization server, covering the tokens and secrets that the server issued.
3. **Review the logs.** Look for unrecognized activity in two places: the logs that you saved from the tunnel stack (the tunnel software running in your cluster or on your host) and the logs of your own MCP servers.